An operations analyst, Ingrid, wrote an agent loop that runs until Claude finishes, and she wants a fixed ceiling on the number of requests one question can trigger. The Claude Cookbook recipe "Tool search with embeddings" (November 24, 2025) builds that ceiling into its Python function, which makes one `messages.create` call per turn:

```python
def run_tool_search_conversation(user_message: str, max_turns: int = 5) -> None:
    messages = [{"role": "user", "content": user_message}]
    for turn in range(max_turns):
        ...
```

With the default `max_turns=5`, the loop makes at most 5 calls to Claude. It stops sooner when `response.stop_reason` is `"end_turn"`. For a longer task, Ingrid passes a larger value, as in `run_tool_search_conversation("What's the weather like in Tokyo?", max_turns=8)`. The recipe runs on `claude-sonnet-5-5` and sends the beta header `anthropic-beta: advanced-tool-use-2025-11-20`.